Grzegorz writes accounting software that builds only on a Windows workstation in the office, and he wants Claude to work on that machine while he sits at home with his laptop.

Claude Desktop's SSH sessions fit, because they run Claude Code on a remote machine. For a Windows remote machine, use Microsoft's OpenSSH Server. The shell that the SSH server starts can be `cmd.exe`, Windows PowerShell 5.1, or Git Bash, so Grzegorz makes sure the workstation's server starts one of those three.

One difference from a Linux or macOS remote machine matters before he begins. On the workstation, Claude Code runs on native Windows, where it runs commands unsandboxed. Programs that Claude Code started can also keep running after a session ends, so he should check the machine for them afterward.